**The admin role in Claude Design**

Claude Design's admin role is meant for larger teams. A person who holds it can approve one standard design system and lock down edits. Anthropic's stated purpose for these two powers is that work made in Claude Design always matches company guidelines. The role was described as new in Anthropic's article "Claude Design now stays on brand for daily work," alongside the rebuilt design system import.